A prompt asking Claude for an Excel investment model can specify both content and formatting. For content, it can request base, upside and downside scenarios, sensitivity analysis on growth and exit multiple, a risk assessment, and a comps table showing where comparable public companies trade. For formatting, it can ask for working formulas, frozen panes, conditional formatting and an intentional color scheme. Claude Academy's example prompt includes all of these and focuses the risk assessment on customer concentration.